**My POST to update the IP allowlist timed out. That means nothing was saved, so I can just fire it again?**

A timeout doesn't tell you that. With the Claude Admin API's IP allowlist endpoints (beta, header `admin-ip-allowlist-2026-10-22`), a refused request saves nothing. After a timeout, a 503, or an automatic retry, however, an earlier attempt might have been stored. A 503 means the list couldn't be read or saved, or the save couldn't be confirmed.

Wait a few seconds and read the list before you try again. In Python:

```python
client = anthropic.Anthropic()

allowlist = client.beta.organization.ip_allowlist.retrieve()

print(f"ranges: {', '.join(allowlist.ip_ranges)}")
print(f"version: {allowlist.ip_ranges_version}")
```

Repeating a write that was already saved changes nothing, as long as nothing else changed the list in between.